# Choosing how to create the AWS resources for EFS customer-owned storage

Enterprise Frontier Safeguards (EFS) is in beta on Claude Platform. Its customer-owned storage keeps Sealed Safety Data in your own bucket, which on Amazon S3 calls for a bucket, a KMS key and IAM roles. There are three ways to create them.

| Route | What it requires | Sign of success in AWS |
| --- | --- | --- |
| CloudFormation | The deploy command from the Claude Console, run as shown, with the stack name `anthropic-storage-<RoleDigest>` | `Successfully created/updated stack` and the stack's name |
| Terraform | Terraform 1.5 or later, and AWS provider version 5 or 6 | `Apply complete!`, with outputs including bucket name, region and key ARN |
| Your own tooling | Each resource built by you from the CloudFormation template | Depends on your tooling |

**If you have a stack naming convention,** CloudFormation can't follow it here. The template rejects other names, and the 20-character `RoleDigest` is already in the command.

**If you build the resources yourself,** go to **Create in AWS** in the **Connect storage** dialog, select **CloudFormation** to download the template, then select **Your own tooling** and record the external ID and role ARNs. Carry over every setting, since **Test setup** compares parts of your setup with the template. Fill the `${…}` placeholders with your values, and use `aws` as the partition.

**If you script the setup with the Admin API,** you still visit the Console for the file. An Organization Admin opens the Data retention page, selects **Organization**, clicks **Finish setup** beside the registered bucket, and stops at **Create in AWS**. From there you can run the file, or create the same resources by other means provided they match it.